**One runner class began running out of memory right after an image update. In oncall-kit's worked example, what's the move, and how long before I know whether it worked?**

The fictional runner-infra reference in Anthropic's oncall-kit says that one class hitting out-of-memory (OOM) failures after its image was updated in the window usually means the new image raised the memory floor. The step is to propose pinning the previous image and route the issue to the image owner. The expected resolution window for an image pin is one pool-recycle, about 20 minutes. If jobs still die on the pinned image, the image wasn't the cause, and triage goes back to the first checks with the scheduler ruled in. The example lists this pattern as seen twice, in the invented INC-108 and INC-122.